**Before I write a client for Claude message threads, can someone give me the full set of request types I have to support?**

Message threads (beta header `message-threads-2026-08-12` on every request to `POST /v1/messages`) involve three.

**Create** opens the thread. Send the full `messages`, `system` and `tools`, plus:

```json
"thread": {"type": "create"}
```

**Continue** sends only the messages since the previous response, without `system` or `tools`, plus:

```json
"thread": {"type": "continue", "previous_message_id": "<previous response id>"}
```

**Replay** is the recovery path for when the API can't continue the thread. It has no `type` of its own: you send another create request holding the whole conversation from your own copy, with `system` and `tools`, and carry on from that response's `id`.